**`disableBypassPermissionsMode` in Claude Code managed settings**

`disableBypassPermissionsMode` is a key that turns off `bypassPermissions` mode in Claude Code when its value is the string `"disable"`. It belongs inside the `permissions` object, not at the top level of the file. In managed settings, the organization-deployed level that Claude Code applies above user, project, local, and `--settings` values, it looks like this:

```json
{
  "permissions": {
    "disableBypassPermissionsMode": "disable"
  }
}
```